**Sample changelog for an internal Python wrapper around the Claude Admin and Analytics APIs**

*Release summary.* The wrapper now targets Claude API version `2026-10-21`. That version stopped returning several response fields, so every accessor that read an old name was rewritten. RBAC below means role-based access control.

**Changed: Admin API, RBAC**

- Groups no longer come back with `roles`. The wrapper reads `role_ids`.
- Roles lost `name`. Labels now come from `display_name`.
- Group members lost `group_id` in favor of `rbac_group_id`. The response to removing a member changed the same way, so the removal log was updated too.

**Changed: Admin API, rate limits**

- `group_type` disappeared from organization and workspace rate-limit entries, and from the response to setting a workspace's rate limits. All three code paths now read `group.type`.

**Changed: Admin API, API keys**

- The top-level `workspace_id` is gone, and the workspace ID sits at `scope.workspace_id`. Keys in the default workspace have a value there. Keys scoped to the organization have no such field, which the helper reports as `None`.

**Changed: Claude Enterprise Analytics API**

- The activity summaries response dropped `summaries`, and the wrapper reads `data`.

```python
def role_label(role):
    return role["display_name"]

def limit_group_type(entry):
    return entry["group"]["type"]

def key_workspace(key):
    return key.get("scope", {}).get("workspace_id")

def activity(response):
    return response["data"]
```

*Caller action.* Code that passed raw response dictionaries around and indexed the old names directly needs the same edits.